`include_inherited` set to `true` makes a Claude Tag API read return the values that apply after inheritance, with a caveat for Slack Enterprise Grids. Suppose a channel and its workspace leave `enabled` unset, while the same channel stores `true` under another Grid workspace. The read returns that `true`. In channels shared across workspaces, however, Claude Tag might follow the organization's Slack defaults alone, and no API response shows when it does. The API is a beta available only to Claude Enterprise organizations.